**Q: Users pick a Claude model from a config file, and typos happen. How do I detect "that model doesn't exist" cleanly?**

A mistyped model ID makes the Claude API answer with HTTP 404, so catch your SDK's not-found class. In the Anthropic Python, TypeScript and Ruby SDKs it is `NotFoundError`. Java and PHP call it `NotFoundException`, and C# calls it `AnthropicNotFoundException`.

A 404 can also mean an unknown endpoint or a model that is not available to your organization, so don't tell the user it is definitely a typo. The error is not retryable. Fix the request with a valid ID such as `claude-opus-5-6`.

```python
try:
    msg = client.messages.create(...)
except anthropic.NotFoundError as e:  # 404, e.g. bad model ID
    ...
```